Kwame, head of infrastructure at an engineering consultancy, is hesitant about a proposal on his desk. It suggests letting Anthropic encrypt the company's Claude data with a key that the company supplies, and he reads that as giving up control of the key to a vendor.

Customer-managed encryption keys (CMEK) don't work that way. The organization provisions the key in its own AWS KMS, Google Cloud KMS, or Azure Key Vault and keeps full control of it. Anthropic's part is to use the key to encrypt certain data in Claude, for example the team's chats, projects, and files. Kwame also gets visibility into that use, since each operation Anthropic performs with the key shows up in his cloud provider's audit logs. His company can take this route if it is an eligible organization on an Enterprise plan or the Claude Platform.